**Q: A coworker told me that one component of the MakeBox plugin for Claude covers both appointments and the sales pipeline. True?**

Your coworker has it right. The AI CRM by MakeBox plugin, listed in the Claude marketplace, includes makebox-crm-calendar-sales, which reviews four kinds of MakeBox CRM data: calendars, appointments, sales opportunities and pipelines. The name reflects the pairing, with calendars and appointments on the scheduling side and opportunities and pipelines on the sales side. Two details of its description matter. The verb used is "review", and the review takes place in an authorized location. CRM here stands for customer relationship management, and the plugin reaches the location through MakeBox MCP.